# Python SDK quick reference for Claude Tag Bundle domain calls

Three methods under `client.beta.organization.claude_tag.bundles.domains` create and read domain entries, the rules in a Claude Tag Bundle that allow or block Claude's requests to named hosts. They belong to the Claude Tag API, which is in beta and restricted to Claude Enterprise organizations.

| Method | First positional argument | Scope on the Enterprise Admin API key |
|---|---|---|
| `create` | Bundle ID (`capp_`) | `write:claude_tag` |
| `list` | Bundle ID (`capp_`) | `read:claude_tag` |
| `retrieve` | Entry ID (`apr_`), plus the `bundle_id` keyword | `read:claude_tag` |

The key goes in `ANTHROPIC_API_KEY`, and the general Claude Tag API prerequisites apply as well.

```python
import anthropic

client = anthropic.Anthropic()
domains = client.beta.organization.claude_tag.bundles.domains
bundle = "capp_011CZkZjLP1cWxj5EtMmdgbq"

blocked = domains.create(
    bundle,
    match={"hosts": ["uploads.example.com"]},
    action={"type": "block"},
)

for domain in domains.list(bundle):
    print(domain.id, domain.match.hosts)

entry = domains.retrieve("apr_01Tk7mWb4XcQ9dF2yLs8Vn3e", bundle_id=bundle)
```

**Notes on `create`.** The `block` action refuses requests to a host that Claude could otherwise reach, and `{"type": "allow"}` makes an allow entry. Domain entries don't cover every request: pages opened with Claude's fetch tool are one example.

**Notes on `list`.** Use it to audit entries or look up an ID. The result is paginated with the newest entry first, and the Python loop fetches additional pages on its own. Entries added in claude.ai are included, and some can be read-only, meaning the API can neither update nor delete them. Hosts allowed by credentials are absent, so read the Bundle's credentials too.